A research engineer notices that his agent's session has several threads active, yet the tool log on his server shows a strict queue: each lookup begins only after the previous one ends.

This is the default behavior. When the Anthropic TypeScript SDK serves managed-agents sessions from a self-hosted environment (a beta feature), tool calls run one at a time. To let the calls of different session threads run concurrently, he passes a higher `maxConcurrentCalls`. The value `null` means no limit.

The change puts a requirement on his code: the tools must then be safe to call concurrently. One of his tools appends results to a shared file and assumes that nothing else writes to it in the meantime, so he fixes that tool before raising the number. If some tool cannot be made safe, leaving the default keeps the calls sequential.